A renovation company's office manager wants site notes posted under the matching Zoom to-do item, and she wants a note removed when it lands on the wrong job. Her contractor asks which calls do this.

The Comment operations of the Zoom Tasks API cover it. As listed in the Tasks reference of the partner-built Zoom plugin in Anthropic's knowledge-work-plugins repository, they are:

```
GET    /tasks/items/{taskId}/comments
POST   /tasks/items/{taskId}/comments
DELETE /tasks/items/{taskId}/comments/{commentId}
```

GET retrieves a task's comments under operation ID `GetAV1TasksComment`. POST adds a comment to the task under `addComment`. DELETE removes a comment under `DeleteTaskComment`, and its path needs both the task's `{taskId}` and the comment's `{commentId}`. A misplaced note can therefore be deleted from the wrong task and posted to the right one with these calls.